**How to troubleshoot a Zoom chatbot that receives no webhook events**

This procedure follows the Team Chat troubleshooting guide in the Zoom plugin for Claude, a partner-built plugin kept in Anthropic's knowledge-work-plugins repository on GitHub. The plugin's README describes it as a tool for planning, building, and debugging Zoom integrations. The guide's file, `partner-built/zoom-plugin/skills/team-chat/troubleshooting/webhook-issues.md`, is titled "Webhook Issues (Chatbot API)", and its entry "No Events Arriving" covers an integration that hears nothing from Zoom.

A webhook is a message sent to your application when an event happens, and the endpoint is the address where your application receives it. When that endpoint stays silent, the guide gives three checks, listed here in its order.

1. **Look at the endpoint.** Make sure it can be reached publicly, and that it is reachable over HTTPS. Both conditions are part of the check, so an address that is public but lacks HTTPS still fails it.
2. **Look at the app and account.** Confirm that the correct app/account is installed and subscribed. This means asking whether it is the right one, whether it is installed, and whether it has a subscription.
3. **Look at verification.** Review the verification settings. The guide names two of them: the secret token and the validation flow.

For a Zoom integration that is broken in a less obvious way, the same plugin offers a slash workflow, `/debug-zoom`, which its README lists for triage.